**Reorganizing the directories of a memory store**

As a Claude Managed Agents memory store (beta) grows, a developer may want entries filed under different directories or given clearer names. Relocating an entry is a rename, done through the ordinary update call by supplying a new `path`. Adding `content` to that request rewrites the text as well. This Python SDK example does both to the memory `mem` in `store` with `memories.update()`:

```python
client.beta.memory_stores.memories.update(
    mem.id,
    memory_store_id=store.id,
    path="/conventions/indentation.md",
    content="Always use 2-space indentation.",
)
```